A Python script that prompts Claude on Microsoft Foundry using an API key needs a Foundry-specific client, one that accepts your key and your Foundry resource name. Import `AnthropicFoundry` from `anthropic` for this. Below, the key comes from an environment variable, `example-resource` stands for your resource, and `model` carries the deployment name `my-claude-deployment`.

```python
import os
from anthropic import AnthropicFoundry

client = AnthropicFoundry(
    api_key=os.environ.get("ANTHROPIC_FOUNDRY_API_KEY"),
    resource="example-resource",
)

message = client.messages.create(
    model="my-claude-deployment",
    max_tokens=1024,
    messages=[{"role": "user", "content": "Explain recursion briefly."}],
)
print(message.content)
```